A research coordinator at a small device company has finished gathering background on similar trials and wonders what document she will actually have after the next stage. She is using the clinical-trial-protocol skill, a Claude Code skill in the anthropics/healthcare GitHub repository that drafts preliminary trial protocols in steps.

The next stage is Step 2, the Protocol Foundation subskill, defined in `02-protocol-foundation.md`. It tells Claude to create `waypoints/02_protocol_foundation.md`. A waypoint is a file that the skill saves between steps so that later steps can pick up the work. The instructions stress that this is a new file, written in markdown, beginning with the title page and followed by protocol Sections 1-6. She should expect roughly 100KB and about 1,500 lines. That size reflects Sections 1-6 only; the remaining sections come in later steps.